**Changing or clearing a Slack workspace's Claude Tag settings**

To change some of a Slack workspace's stored Claude Tag settings, a caller sends only those settings, and the omitted ones keep their values. Null has a specific meaning: it clears the setting, and the workspace goes on to inherit it. A single refused value means that none of the settings in that request get stored. Anthropic's beta Organization API provides this partial update as Update Slack Workspace:

```
POST /v1/organizations/claude_tag/slack_workspaces/{id}
```